`display_name` is the field of a `BetaOrganizationTunnel` object that carries a human-readable name for an MCP tunnel, such as `"Production"`. The name is a string of 1–255 characters. The field is `null` when the name is unset or withheld, so client code has to handle a missing value. The object is what the Claude Admin API's Archive Tunnel endpoint, which is in beta and deprecated, returns.